**Four mistaken beliefs about risk detection on a self-hosted Managed Agents server**

Risk detection is the feature of a self-hosted Claude Managed Agents server that runs checks over agent sessions, flags risky ones, and can email about them or pause agents. Each belief below leads an operator to expect something the feature won't do.

*"Toggling the feature resets a stuck check."* It doesn't. When the server crashes in the middle of a check, that check blocks new ones and clears 20 hours after its start time. Turning risk detection off and back on leaves it in place. During the wait, the server log can show `waits for an open run`.

*"Once mail is configured, the backlog gets sent."* No such catch-up happens. Sessions that a daily check found while the server had no `mail` settings are never emailed about. Dismissed sessions follow a related rule: an email about one goes out only if a later review flags it again.

*"Resuming an agent settles the matter."* A resume gives the agent no exemption. If it still meets the "Pause agents automatically" rule, the next check can pause it once more.

*"Every deployment has the feature."* Two kinds of deployment run without it. Risk detection is off when you use your own authorization service. It is also off when the server is set up for several tenants or set up to reject calls with no workspace, and in that case the startup log contains `risk_detection.serve stays off`.